An open-source maintainer wants an agent to work on her project's code, which anyone can already read on GitHub. Creating and storing a credential just to give the agent public code feels unnecessary to her.

Managed Agents covers this case from version 12.47.0 (2026-09-10) of the Anthropic C# SDK. That release added support for mounting public GitHub repositories in Managed Agents sessions without an `authorization_token`. Mounting makes the repository available to the session, and she can leave the token out because her repository is public. The change was stated for public repositories only. The same release also added auto mode tool permissions for Managed Agents, so an upgrade to 12.47.0 gives her both additions when she configures the session and the agent's tools.